At the end of spring term, a consumer protection clinic director faces two tasks: open cases have to pass to students who have never seen them, and those new students have to learn how the clinic works. Anthropic's claude-for-legal legal-clinic plugin gives each task a command. `/legal-clinic:semester-handoff` builds a transition memo for each case, written for the incoming cohort. `/legal-clinic:ramp` onboards the new semester's students to the clinic's procedures, its tools and its norms for handling cases.

```
/legal-clinic:semester-handoff
/legal-clinic:ramp
```

The plugin's cold-start-interview skill, the professor's one-time setup, has Claude suggest that the professor run `/ramp` personally as a first task. Doing so shows the director exactly what students will see when the semester begins.